Archiving is what happens to a personal API key on Claude Platform when its user is removed from the organization. A personal key belongs to one user, and its archived state is not undone by a later invitation. If the same person is re-invited to the organization, the archived keys are not restored, and the user needs to create new keys before calling the Claude API with a personal key again.